**Sticky routing lasts about an hour**

Sticky routing applies after server-side fallback (Claude Messages API, beta) has moved a refused request to a fallback model. For about 1 hour, the API can send later requests in that conversation directly to the fallback model. The purpose is to skip an attempt on the requested model that would probably be declined. The behavior covers the conversation in which the fallback took place.